**Code intelligence plugin (Claude Code)**

A code intelligence plugin gives Claude Code a direct way to navigate code. With one in place, Claude can jump straight to a definition instead of reading through many files to locate it. The recommendation applies to people working in a typed language, where it is one of the tools worth connecting alongside CLIs and MCP servers.